# Code Review: Extension Advertisement in a Multi-Version MCP Client

The client under review speaks several Model Context Protocol (MCP) versions, including `2025-11-25` and `2026-07-28`. It uses an extension (an optional protocol addition) shown here with the placeholder identifier `io.modelcontextprotocol/my-extension`.

**Finding 1: the extension is declared only in `initialize`.**

```json
"params": {
  "protocolVersion": "2025-11-25",
  "capabilities": {
    "extensions": { "io.modelcontextprotocol/my-extension": {} }
  },
  "clientInfo": { "name": "ExampleClient", "version": "1.0.0" }
}
```

This is correct for `2025-11-25` and earlier: the client writes `params.capabilities.extensions` in the `initialize` request and reads the server's `result.capabilities.extensions` in the response. Keep it for those versions. It does not cover `2026-07-28` and later, where the client advertises support inside each request. Add this to the `params` of every request, including `tools/call`:

```json
"_meta": {
  "io.modelcontextprotocol/protocolVersion": "2026-07-28",
  "io.modelcontextprotocol/clientCapabilities": {
    "extensions": { "io.modelcontextprotocol/my-extension": {} }
  },
  "io.modelcontextprotocol/clientInfo": {
    "name": "ExampleClient",
    "version": "1.0.0"
  }
}
```

The identifier and the settings object follow identical rules in both locations.

**Finding 2: a planned change removes the advertisement after promotion.** The author intends to delete the extension entry everywhere as soon as a Standards Track SEP promotes the extension into the core specification. Suppose that promotion lands in protocol revision R. The author is right about requests declaring R or later, for which the feature counts as core behavior with or without advertisement. The plan fails for revisions before R, where the extension's final revision still applies. Because this client continues to support earlier revisions, it should go on advertising the extension.